`budget` is a session-creation setting in Claude Managed Agents (beta) that puts a hard dollar cap on the session's spend. Its amount is expressed in cents, so "500" means $5. When the cap is hit, the session pauses with `budget_reached`. Changing the budget or removing it lets the paused session resume.